**`schedule.upcoming_runs_at`, `status` and `paused_reason`**

`schedule.upcoming_runs_at` is a field returned when a deployment is created in Claude Managed Agents (beta), and it gives the next times the deployment will fire. It is nested in the same `schedule` object that holds the cron settings. The CreateDeployment response also includes `status` and `paused_reason`. In the Python and TypeScript SDKs, the call producing this response is `client.beta.deployments.create`, which sets the `managed-agents-2026-04-01` beta header automatically.